After finishing in Anthropic's portal, an engineer at a shift-scheduling platform sees an unfamiliar organization in the Claude Console next to the usual one and can't tell where the storage and workspace work belongs.

During setup of Enterprise Frontier Safeguards (EFS) on Claude Platform, the Verification Portal (portal.anthropic.com) may create or link another organization for customer use. When it does, the remaining steps happen in that organization: checking access on the Programs page, connecting the bucket and creating the workspace that has EFS on.

A different outcome needs a different response. An organization that processes protected health information (PHI) doesn't get EFS. If the company's organization processes PHI and the portal offers no other organization, the admin stops there and asks the Anthropic account team.